**I thought any Claude Code setting could go in any settings file. I put a policy key in our project settings and nothing happened. Why?**

You may have hit a managed-only key. Most Claude Code settings keys do work in any scope, but a handful are read only from managed settings, meaning server-managed settings from the claude.ai console (Teams and Enterprise plans) or endpoint-managed settings deployed to devices. Placing one of these keys in a user or project settings file has no effect. The managed-only set includes permission and plugin controls. To confirm whether your key belongs to it, read the Scope column of Claude Code's All settings index, which covers the full set. If it does, have an admin put the key in managed settings.